# Agent settings, environment settings and local files in a self-hosted sandbox

Claude Managed Agents (beta) separates the agent from the environment where its tools execute. A `self_hosted` environment is a work queue served by an environment worker, a process that you run on your own infrastructure. Knowing which piece owns what prevents several configuration mistakes.

**The model belongs to the agent.** The environment carries no model setting, and any Claude model that Managed Agents offers works with a self-hosted sandbox. By family, the supported IDs are:

- Fable: `claude-fable-5-2`, `claude-fable-5-1`, `claude-fable-5`
- Mythos: `claude-mythos-5-2`, `claude-mythos-5-1`, `claude-mythos-5`, `claude-mythos-preview`
- Opus: `claude-opus-5-6`, `claude-opus-5-5`, `claude-opus-5`, `claude-opus-4-8`, `claude-opus-4-7`, `claude-opus-4-6`, `claude-opus-4-5-20251101`
- Sonnet: `claude-sonnet-5-6`, `claude-sonnet-5-5`, `claude-sonnet-5`, `claude-sonnet-4-6`
- Haiku: `claude-haiku-5-5`, `claude-haiku-4-5-20251001`

**Skills and memory stores are kept by Anthropic.** What your sandbox has is a copy for the session. The copy arrives in the middle stage of a session's life: after Anthropic has enqueued the session as a work item, the worker claims it and downloads the agent's skills together with the session's memory stores. In the last stage Claude runs at Anthropic and requests tool calls, and the worker carries them out locally and reports each result.

**The working directory is a worker setting.** With the `ant` CLI you pass it as `--workdir`, and leaving the flag out selects the current directory. On Linux, choose `/workspace`, the place where Anthropic's cloud sandboxes keep skills and repositories:

```bash
sudo mkdir -p /workspace && sudo chown "$USER" /workspace
ant beta:worker poll --workdir /workspace
```

A Mac cannot create `/workspace`, since its root volume is read-only, so use `~/workspace`. An agent with skills then needs the full path of that directory written into its system prompt.